Claude can update a finance dashboard it made earlier when the user uploads two things together: the existing dashboard file and the new invoice records. It adds the latest data and keeps the formatting and features the same. A request for this might say: "Here's my dashboard from last month and my new December invoices. Can you add the new data and update the monthly totals?"